**Could someone show a minimal Python example that checks a local marketplace zip? I'd also like to send a label field with it so I can tell runs apart.**

The Claude Enterprise Plugins API's `validate_archive` takes an open file in the Python SDK:

```python
client = anthropic.Anthropic()

with open("marketplace.zip", "rb") as archive:
    report = client.organization.plugin_marketplaces.validate_archive(archive=archive)

print(report.valid)
print(report.total_plugin_count)
```

`report.valid` is the verdict. `report.total_plugin_count` is the number of plugins that `marketplace.json` declares, and it is `0` when that file could not be read.

Keep the label in your own logs. The request is `multipart/form-data` with exactly one part, named `archive` and sent as a file part with a file name. No other form field is accepted.